**Q: What's the odd comment `/*__EXT_APPS_BUNDLE__*/` in the MCP app widget HTML? Safe to delete?**

Keep it. In the widget templates of the `build-mcp-app` skill (from the `mcp-server-dev` plugin in anthropics/claude-plugins-official), each widget is static HTML with exactly one placeholder, and that comment is it. At server startup it gets replaced with the `@modelcontextprotocol/ext-apps/app-with-deps` bundle, rewritten so that it exposes `globalThis.ExtApps`. The line after it depends on the substitution, because that line takes the `App` class from the global the bundle defines:

```html
<script type="module">
/*__EXT_APPS_BUNDLE__*/
const { App } = globalThis.ExtApps;
```

With the comment gone, the server's replacement would have no marker to match.